`../design-space-explore/reference/cad-adapter.md` is the file that the `rfq-to-quote` skill, part of Anthropic's Claude for Manufacturing plugin, tells Claude to load at step 7, the design step. The timing is specific: it is read before the first call to Autodesk Fusion. Its contents are the calls for creating a model from scratch, saving a model as new and importing a STEP file, together with the connector behaviors that break those calls.